The default data folder of the now-closed Claude Science desktop app is `~/.claude-science/`, or `%USERPROFILE%\.claude-science\` on Windows. It always holds the member's sign-in tokens and the shared package environment. The data directory, which stores conversations, artifacts, and workspace files, is this same folder unless another one is set. Setting another data directory does not move the tokens or the package environment.